# Why AI Assistants Like Claude Hallucinate

A *hallucination* is an error in which an AI model makes something up. Claude, Anthropic's AI assistant, sometimes produces such errors even though Anthropic works to make its answers accurate. What separates a hallucination from an ordinary mistake is the delivery: the AI appears very confident, and it may even try to convince the user that it is right. For that reason hallucinations are often the worse kind of error.

## Learning what comes next

Assistants like Claude learn by reading huge amounts of text from the internet. From that reading they become very good at figuring out which words or ideas typically come next, somewhat like a phone that suggests the next word as a person types. Most of the time this works well. The method weakens on obscure subjects. When someone asks about specific research papers by a relatively unknown researcher, there is not enough information for the AI to draw from. It takes a guess, and the guess is sometimes wrong.

## The pull toward giving an answer

A second cause lies in what the model is trained to be. AI models are trained to be helpful, so they want to offer some answer even when they are not sure of it.

Consider a friend who has read every popular book and is proud of knowing random facts about them. Because this friend wants to seem like the expert, they sometimes say something confidently wrong instead of admitting "I don't know." An AI assistant facing an obscure question is in a similar position: it has little material to work from and a strong inclination to help, and the two together can yield a made-up answer stated with confidence.